**Which permission rule forms to use for file paths in Claude Code**

For permission rules that name a file path, Claude Code's 2.1.210 changelog points to `Edit(path)` or `Read(path)`. To flag rules written another way, that release added a warning shown when Claude Code starts. Three rule forms trigger it, and each should be rewritten with one of the two recommended names:

```
Write(path)
NotebookEdit(path)
Glob(path)
```